**Member handlers and batch processor: the two halves of the tool-call step**

Member handlers are functions that wrap your browser automation for the Claude API's browser use tool. Each one performs a member tool such as `navigate` or `screenshot` and returns the content of its result. The batch processor sits above them. It walks the `tool_use` blocks in order, dispatches each to a handler, echoes `toolset_name` on every result and applies the halt rule, which skips all calls after the first failure while still answering them. The standard agent sampling loop calls this step, with `browser_toolset_20260801` in `tools`.